An e-learning platform has tutoring agents that were each tied to a region when they were created. The team now plans to move model calls from the Claude API to Microsoft Foundry, and in a trial run the agents kept working and kept displaying their region, so everything looked preserved.

That display is misleading. In self-hosted Claude Managed Agents, an agent pins its inference region with `inference_geo`, and the pin is honored only with the `anthropic` inference provider. Once the server switches to a different provider, such as `foundry`, existing agents continue running and still show their region, but the server ignores the value and gives no warning.

The check therefore has to happen before the switch: collect the regions that the agents pin, and confirm that the new provider runs in those regions. The agent's own region field can't confirm it afterward.